# The Beta Agents API: Endpoints and Tool Configuration

Anthropic's Claude API reference documents a beta Agents API with five operations, all under the path `/v1/agents`. Two of them address the collection as a whole. A `POST` to `/v1/agents` creates an agent, and a `GET` on the same path lists agents.

The other three address one agent, identified by the `{agent_id}` segment of the path:

```
GET  /v1/agents/{agent_id}           Get Agent
POST /v1/agents/{agent_id}           Update Agent
POST /v1/agents/{agent_id}/archive   Archive Agent
```

Updating uses the `POST` method, and so does archiving, which adds the `/archive` suffix to the agent's path.

Alongside these endpoints, the beta Managed Agents API defines types that describe how an agent's tools are configured. `BetaManagedAgentsAgentToolConfig` holds the configuration for one specific agent tool. Its counterpart, `BetaManagedAgentsAgentToolConfigParams`, is a configuration override for a specific tool within a toolset, which is a group of tools. Both are unions, meaning that a value takes one of several forms, and each has eight per-tool members. Among them are the types for the bash, edit and read tools, such as `BetaManagedAgentsBashToolConfig` in the first union and `BetaManagedAgentsBashToolConfigParams` in the second.

A toolset can also carry a default `permission_policy`. This setting determines whether tool calls are approved automatically or require confirmation. Its value is one of three policy types:

- `BetaManagedAgentsAlwaysAllowPolicy`
- `BetaManagedAgentsAlwaysAskPolicy`
- `BetaManagedAgentsAutoPolicy`